Existing applicants were the people who received invites to Anthropic's added Tokyo event on 11 June 2026. Anthropic gave the demand for in-person attendance at Code with Claude as the reason for handling invites this way, and it noted that space was limited. There was no charge for attending in person. These terms applied to Code with Claude: Extended Tokyo.